A ski resort's developer has a Claude agent that drafts a slope-conditions bulletin on a regular timetable. His setup is a timer script, a spreadsheet where he notes each time it fired, and a line that he comments out when the lifts close for the season.

Claude Managed Agents offers scheduled deployments, which cover those three home-made parts. A scheduled deployment is defined by its deployment fields, so the setup lives on the platform. It keeps a run history, which takes over from the spreadsheet. It can also be paused, which suits the months without snow.

If he prefers to keep the definition in his repository, `ant apply` in the `ant` CLI (version 1.30.0 or later) creates and updates deployments from files. He must commit the `claude-lock.json` file that it writes, so that later applies update the same deployment instead of creating another.